A language-learning app generates lessons with a Claude agent, and some requests involve specialist work: checking grammar examples, drafting audio scripts, writing quizzes. The developer built a keyword matcher that scans each request and appends "hand this to the quiz writer" when it spots the right word. It misses half the cases.

Claude's latest models (Anthropic's prompting guidance covers Claude 4.6 and later models and Claude Haiku 4.5) orchestrate subagents natively. A subagent is a specialized helper that the main agent delegates work to. These models recognize when delegation would help and do it proactively, with no explicit instruction. The developer can drop the matcher and put the effort into tool definitions: make each subagent available as a tool and describe clearly what it does.

Overuse is the thing to monitor afterward. Claude Opus 4.6 has a strong tendency to use subagents where direct work would do.